**Q: Why are `model` and `speed` null on every row of my Claude per-user usage pull? Is the data broken?**

The data is fine. The legacy Claude Enterprise endpoint `GET /v1/organizations/analytics/user_usage_report` (API key scope `read:analytics`) leaves `model`, `context_window`, `inference_geo` and `speed` null unless that dimension is in `group_by[]`, as in `group_by[]=model`. Once grouped, `context_window` is `0-200k` or `200k-1M`, `inference_geo` is `global` or `us`, and `speed` is `fast` or `standard`.

Some nulls survive grouping. `model` can be null for usage not attributed to a specific model, such as code execution or some flat fees. `context_window`, the pricing tier, can be null where no tier exists, such as code execution. `inference_geo` can be null where the region is not set, which are the rows that `inference_geos[]=not_available` matches.